Two Claude API projects set aside the same sum for latency work, and only one has an eval. The project without one does best to time the changes most likely to matter and add the cheapest quality check it allows, reporting directions instead of wins. The project with an eval can go further, though a small sum still buys only directions and approximate sizes. What its eval makes possible is the measured search, scaled to the budget.